# Worked example: a `left_click_drag` call in the Claude Messages API

Suppose an item on a web page has to move from a point near the upper left of the browser viewport to a point farther right. In the Claude Messages API's browser toolset, the `left_click_drag` tool does this with an input of type `BrowserLeftClickDragInput`:

```json
{
  "from": { "type": "coordinate", "x": 120, "y": 240 },
  "target": { "type": "coordinate", "x": 560, "y": 240 }
}
```

The button goes down at `from`, the drag runs to `target`, and the button is released there. Each endpoint has to be a `BrowserCoordinateTarget`, so an element reference cannot stand in for either one.

The numbers are viewport pixels, which use the same frame as a full-viewport screenshot. The value `x` counts from the viewport's left edge and `y` from its top edge, and neither may fall below 0. Here the drag starts 120 pixels from the left and ends 560 pixels from the left, and both endpoints are 240 pixels below the top.

This input has no `tab_id`. That field is optional and takes a string or null, and when it is omitted the drag happens in the active tab.

The input travels inside a `BrowserLeftClickDragToolUseBlock`. That block has `type: "tool_use"`, an `id` string matching `^[a-zA-Z0-9_-]+$`, a `caller`, the `input` shown above, `name: "left_click_drag"` and `toolset_name: "browser"`. Blocks for `left_click`, `left_mouse_down`, `left_mouse_up` and `list_tabs` have the same six fields, each with its own tool name in `name` and its own input type in `input`.